A front-end developer at an insurance firm types a speed-up command into a session in Claude Desktop's Code tab, and the reply says the option isn't available. He is about to file a help desk ticket, assuming his installation is damaged.

His company runs a third-party (3P) deployment, and this is how it now works there. Claude Desktop v2.9939.2, released 2026-09-24, changed Code and Cowork sessions in third-party deployments to start Claude Code with fast mode turned off. The command he typed is:

```
/fast
```

Since that release, it reports that fast mode is not available. Moving the work to Cowork won't help, because Cowork sessions start with fast mode off as well. He carries on in the session without it.